Suppose an application needs to learn from code what Claude Fable 5.2 can do and what limits apply to it, without relying on values someone copied into a configuration file. Claude Platform supports this kind of lookup for `claude-fable-5-2`: limits and capabilities can both be retrieved programmatically. The interface to call for the query is the Models API.